One agent may run sessions for many people, each with credentials of their own. Which feature fits that need in Claude Managed Agents (beta)? The developer wants to register a given user's credentials at the time that user's session is created. Claude Platform covers this case of per-user credentials at session creation with vaults, which the developer uses to authenticate.